**Q: We've prototyped an agent and want to ship it for real. What does Anthropic say Claude on Google Cloud brings to production agents?**

A: Anthropic points to three ingredients working together. The first is what it calls Claude's "frontier performance." The second is support for MCP, the Model Context Protocol. The third is Google Cloud's platform, which Anthropic describes as comprehensive. According to Anthropic's Claude on Google Cloud page, under the heading "Build intelligent agents," combining these three lets teams deploy powerful agents in production. Claude on Google Cloud is the offering that runs Anthropic's Claude models with Google Cloud's infrastructure, governance, and scaling.